**Timeline of an automated Zoom meeting**

This sequence draws on the Meeting Automation guide in the Zoom plugin for Claude, a partner-built plugin in Anthropic's knowledge-work-plugins repository.

**Before writing code.** The guide recommends the Zoom REST API, through its primary `zoom-rest-api` skill, when the aim is deterministic backend automation. When the aim is tool invocation by an AI agent, such as managing meetings in natural language, it points to the optional `zoom-mcp` skill. The remaining stages assume REST.

**At creation.** A `POST` to `https://api.zoom.us/v2/users/me/meetings` creates the meeting. It is sent with `Authorization: Bearer {accessToken}` and `Content-Type: application/json`. The quick-start body is:

```json
{
  "topic": "Automated Meeting",
  "type": 2,
  "start_time": "2024-01-15T10:00:00Z",
  "duration": 60
}
```

The `start_time` there is a UTC timestamp. For a repeating series, the guide's examples state the end point in the `recurrence` object of the creation request. The daily example counts occurrences with `end_times`, and the weekly example gives a date with `end_date_time`.

**When plans change.** A `PATCH` to `https://api.zoom.us/v2/meetings/{meetingId}` revises `topic`, `start_time`, `duration` or `settings`. The settings object covers `host_video`, `participant_video`, `join_before_host`, `waiting_room` and `mute_upon_entry`, along with `auto_recording`, whose values are `'local'`, `'cloud'` and `'none'`.

**As people sign up.** Each person is registered with a `POST` to `https://api.zoom.us/v2/meetings/{meetingId}/registrants` that supplies `email`, `first_name` and `last_name`. In the plugin's example, a `custom_questions` array of `{ title, value }` objects records a company and a role. Zoom's response includes that registrant's `join_url`.